**Finding the OAuth scope for a Zoom Phone endpoint**

To match a Zoom Phone API call to its granular OAuth scope, a developer combines four parts: `phone`, an action (read, write, update or delete), a resource and a level.

```
phone:<action>:<resource>:<level>
```

For devices, numbers, plans, roles and private directories, each endpoint is listed at two levels, `:admin` and `:master`. The endpoint-to-scope tables, taken from Zoom's developer documentation, are kept in the OAuth skill of the partner-built Zoom plugin in the anthropics/knowledge-work-plugins repository. The file that holds them is `granular-scopes.md`.